**We have clusters on AKS, on GKE and on our own hardware. Which of them can host `runc` sandboxes for self-hosted Claude Managed Agents, and what goes in `platform`?**

The GKE cluster is out: running sandboxes under `runc`, the standard container runtime, requires a cluster outside Google Kubernetes Engine. For the remaining clusters, `platform` in the sandbox values file, `cma-values.yaml`, must be `eks`, `aks`, or `generic`. Dropping gVisor or Kata waives only the sandboxed runtime. The cluster must still meet the rest of the requirements for other clusters, and its sandbox nodes must run no other workloads. Check first whether the nodes can run gVisor or Kata, which Anthropic recommends, because `runc` sandboxes share the node's kernel and a kernel flaw can give an agent control of the node.